**Briefing: the ICE Data Services plugin for Claude**

ICE Data Services is a plugin listed in the Claude marketplace on claude.com. Its listing states its purpose in one line: "Analyze U.S. fixed income trade and reference data." Fixed income here means bonds and similar debt securities, and the stated market is the United States. The listing page carries an "Add to Claude" link.

That one-line purpose names two kinds of data, and the plugin covers both.

*Trade data* is the record of transactions in a bond. With the plugin, a Claude user can query real-time and historical bond trades across corporate, agency and securitized products reported to FINRA TRACE. Municipal bond trades are also open to query, and those are the trades reported to MSRB RTRS. TRACE and RTRS are the two reporting systems from which the queryable trades come, with FINRA attached to the first and MSRB to the second.

*Reference data* describes the bond itself and not a transaction in it. The ICE Data Services plugin can look up this information, including coupon details (the terms of the interest that a bond pays) and maturity dates (the dates on which principal falls due).

In summary, the plugin reaches four categories of bond trades: corporate, agency and securitized through TRACE reports, and municipal through RTRS reports. It adds descriptive lookups for bonds alongside those trade queries.